**I've been looking at the Plintify plugin for Claude, and I had the impression it only does bills of quantities. Is that all it handles?**

No, the computo metrico (bill of quantities) drawn from the project papers is only the first item. According to Plintify's listing in the Claude marketplace, the plugin also handles the capitolato (specifications), the POS, the SAL, the verbale dei nuovi prezzi (new-prices report), the cronoprogramma (works schedule) and the closure of the construction site. The listing names PriMus computi in XPWE format too, in its words "computi PriMus in XPWE". All of these belong to Italian construction documentation, which is the field the plugin covers.